**Q: Python example of forcing a tool? And do I strip the other tools out of the request?**

No stripping needed. With the Anthropic Python SDK you pass the full `tools` list as usual and add `tool_choice`, the parameter that says how Claude should pick tools. Here `tools` holds your tool definitions, for instance `print_sentiment_scores` and `calculator`:

```python
from anthropic import Anthropic

client = Anthropic()

def analyze_tweet_sentiment(query):
    response = client.messages.create(
        model="claude-haiku-5-5",
        max_tokens=4096,
        tools=tools,
        tool_choice={"type": "tool", "name": "print_sentiment_scores"},
        messages=[{"role": "user", "content": query}],
    )
    print(response)
```

The model has to be one that accepts a forced choice. Claude Haiku 5.5 does. The same request sent to Claude Opus 5.5, Claude Sonnet 5.5 or Claude Fable 5.1 fails with a 400 error. Because the other tools remain available, Claude can still call them in the same turn alongside the forced one.